**Briefing: TestDino Plugins**

**What it is.** TestDino Plugins gathers the official plugins and integrations for TestDino (app.testdino.com). Through the TestDino MCP server, it connects Playwright, CI/CD and AI coding agents to a team's test data. Users then work in natural language to inspect runs, debug flaky tests and manage manual testing.

**What is listed.** The README for TestDino Plugins names one integration, testdino-mcp. It is a remote MCP server for AI coding agents, and its status is Stable.

**Manual testing support.** An agent connected to the server can create and update manual test cases, suites and runs, down to the result for each case. Releases or milestones can be listed, inspected, created and updated. Exploratory testing sessions can be created and tracked.

**Audits.** The TestDino audit flow can be run on Playwright test code. The example request is "Run a TestDino audit on this Playwright spec".

**License and location.** The README shows an MIT license. It is found at testdino/README.md in the anthropics/claude-plugins-community repository on GitHub.

**Where to look next.**

| Need | Location |
| --- | --- |
| Product | app.testdino.com |
| Documentation | docs.testdino.com |
| Remote MCP guide | docs.testdino.com/mcp/remote |
| MCP server code | github.com/testdino-hq/testdino-mcp |
| Email support | support@testdino.com |